A beekeeping log app lets a keeper talk through each hive inspection with Claude, and the keeper taps "Close hive" when the lid goes back on. The developer wants that tap, and nothing else, to shrink the chat into a recap before the keeper walks to the next colony.

On-demand compaction on the Claude API matches this design, because the application decides when a conversation gets summarized. The feature is in beta. When the button fires, the backend sends a single request holding the conversation, the parameter `"compaction": {"type": "summarize"}` and the `compact-2026-09-04` beta header. Claude returns a summary where a reply would normally be. The app then carries on from that summary, which stands in for the earlier messages in later requests. The conversation must still fit the model's context window at that moment, so the app has to compact before outgrowing it.